The host-side custom tool pattern in Claude Managed Agents works as a round-trip. Your application defines a custom tool on the agent. When the agent calls that tool, the session pauses with the stop reason `requires_action`. Your own process then runs the query, for example with pymongo against MongoDB, and posts the answer back as a `user.custom_tool_result` event through the Anthropic SDK's beta events API. In Python the returned event looks like this, where `event_id` identifies the tool call and `result` is the query output:

```python
{
    "type": "user.custom_tool_result",
    "custom_tool_use_id": event_id,
    "content": [{"type": "text", "text": json.dumps(result)}],
}
```